**I'm new to the Claude API. Do I get one generic exception when something goes wrong, or can I tell failures apart?**

You can tell them apart. The Claude API SDKs let you catch failures at four levels of specificity. The narrowest is a single error code, a named cause such as `enforced_spend_limit_reached`. Next is an HTTP status, for example a 429. Third is a connection failure, where no response came back at all. Last is a general branch for every other error response. Most applications combine several of these, giving special treatment to the cases they care about and sending the rest to a fallback. These error-handling patterns need the latest version of the SDK, so upgrade before you copy them into your project.